**Skipped entries in a Claude Code Desktop task's history**

A skipped entry in the history of a local scheduled task marks a run that Claude Code Desktop skipped. Hover over the entry, which sits on the task's detail page, and Desktop shows the reason. The explanation is that your computer was asleep, that the previous run was still in progress, or that other scheduled tasks were already running.